A program that holds only an organization-management credential has no way to send Claude a message. That limit applies to an Admin API key, and it applies equally to a token carrying `org:admin` as its sole scope. Requests to Messages, Files, Managed Agents and the other APIs that call Claude work with a different key, found on the Claude Console's **API keys** page under the plain label "API key". Its full name is Developer API key.